A travel-planning assistant researches week-long itineraries, and on the biggest requests the answer comes back unfinished. The developer sees a successful response, yet the research has clearly stopped partway.

The field to inspect is `stop_reason`. This assistant uses web search, one of the Claude API's server-side tools, which run on Anthropic's infrastructure instead of in the application. With server-side tools such as web search and code execution, the API runs its own sampling loop on the server. That loop has an iteration limit, and a response that reaches the limit carries `stop_reason: "pause_turn"`.

```python
if response.stop_reason == "pause_turn":
    print("Server-side loop hit its iteration limit")
```

The value marks a turn that can be resumed. The application appends the response to `messages` as an unchanged assistant message and makes another request, and the server carries on from where it stopped.